Revising a Claude Cowork draft depends on how far off it is. If the draft is mostly right, tell Claude what to change rather than starting over, because Claude remembers the conversation and edits faster than it regenerates. If the draft is fundamentally wrong, the prompt was missing an essential piece of context, so point Claude to that context and ask it to make adjustments.